A smoke test for a warehouse inventory assistant needs any one of the team's agents, then that agent's versions. The engineer hard-coded an ID into the script and would like the script to look one up on its own.

List endpoints in the `ant` CLI can hand IDs straight to standard shell tools. With `--transform id --raw-output`, the output is one bare ID on each line, without quotes, so `head` and `xargs` apply directly.

```bash
FIRST_AGENT=$(ant beta:agents list --transform id --raw-output | head -1)

ant beta:agents:versions list --agent-id "$FIRST_AGENT" --format jsonl
```

The first command lists the Claude Managed Agents agents, and `head -1` keeps the top line for the `FIRST_AGENT` variable. The second command passes that value as `--agent-id` and lists the agent's versions in `jsonl` format.